**Q: My settings already have a standing instruction, and I said "go ahead" when I kicked off the portfolio review. Why am I still being asked about saving a portfolio?**

Neither of those counts as agreement under the portfolio-rebalance-review skill in Anthropic's Claude for Financial Advisors plugin. The skill lists four things that do not authorize saving holdings to the analytics platform: invoking the review, a "go ahead" that came before the save request and doesn't mention saving, asking for risk or stress figures before being told they need a save, and a standing instruction in the advisor's settings. In each case the skill tells Claude to ask. Agreement has to be the advisor's own words about a save, given in the current conversation.